Before a detection change reaches the faster models, it must survive a separate Claude validator's check that it generalizes beyond the example, hold up against the evals and get a person's final sign-off. Such a change originates when Claude, triaging a signal like a customer's corrected verdict, an analyst's reclassified alert or a new threat vector, finds the gap is in threat understanding rather than the pipeline, diagnoses the miss and proposes a fix. Anthropic's case study describes this sequence as Doppel's self-healing loop, which ran on Claude Opus before a November move to Claude Fable.